Claude Enterprise's Plugins API gives admins four core management operations. They can list the plugins that exist in their organization, publish new plugins as well as new versions of a plugin, choose which version members get, and set who can use each plugin. Anthropic describes these operations as something admins carry out from their own tools, and offers the API to eligible Claude Enterprise organizations.